Adopting the `agent-memory-2026-07-22` beta header affects pagination when listing memories in a Claude Managed Agents memory store. Page cursors issued without the header aren't valid with it, so start again from the first page. The header's list behavior covers a stable server-defined order and stricter `depth` and `path_prefix` rules. From July 22, 2026, the `managed-agents-2026-04-01` header adopts that same list behavior.